Twenty tool classes in a warehouse team's Ruby codebase all start with the same copied setting, and code review keeps catching new ones that forget it. The tech lead wants one place for the shared rule while individual tools add their own extras.

The Anthropic Ruby SDK supports this because `tool_options`, which declares extra properties of a tool definition on an `Anthropic::BaseTool` subclass, accumulates. Calling it again merges into what was already declared, and a subclass starts from its superclass's options. Shared settings can therefore live on a common base class:

```ruby
class StrictTool < Anthropic::BaseTool
  tool_options strict: true
end

class Calculator < StrictTool
  doc "i am a calculator and i am good at math"
  input_schema CalculatorInput
  tool_options cache_control: {type: :ephemeral}
  # ...
end
```

`Calculator` is sent with its `cache_control` option and with `strict: true` as well, inherited from `StrictTool`.